The per-memory cap in a Claude Managed Agents memory store (beta) is 100 kB, or around 25k tokens, where a memory is a single path-addressed text document. A second limit applies to the store as a whole: it holds at most 10,000 memories. The recommended structure fits both numbers. Keep many small files, each focused on one topic, instead of a few large ones.